**"Our Claude access on Google Cloud is Google managed. What do we instantiate in PHP?"**

Look for the word Vertex, even though the platform's name is Claude Models on Google Cloud (Google managed). The Anthropic PHP SDK places this platform's client in the `Vertex` namespace, so the class is `Anthropic\Vertex\Client`. Build it by calling the static method `::fromEnvironment()` on that class.

```php
use Anthropic\Vertex\Client;

$vertex = Client::fromEnvironment();
```